An intern is handing her laptop back at the end of the summer. She plans to uninstall the Claude Code extension from VS Code and expects that to sign her out.

It doesn't. Uninstalling the Claude Code VS Code extension leaves the saved login on the computer, and the Claude Code CLI uses that same login. She has two ways to remove it. Before uninstalling, she can type `/logout` in the extension's prompt box. Or, at any time, including after the extension is gone, she can run this from the standalone CLI:

```bash
claude auth logout
```

Logging out has a side effect worth knowing in advance: it also removes saved MCP server logins and plugin secrets. Anyone who keeps using the CLI on the machine should expect to lose those as well.